**"CLI not found" at service start in a Claude Agent SDK deployment**

A CLI-not-found failure at service start has different causes in the two SDK languages. In Python, the container or service manager runs your application with a different `PATH` than your shell, so an install that works locally is invisible to the process. In TypeScript, either the image build skipped the SDK's optional dependencies, or `pathToClaudeCodeExecutable` points at a file that doesn't exist in the image.